**Literal values only for organization-provided MCP servers in Claude Code**

Copying a server definition that relies on `${VAR}` references into Claude Code's managed settings as a provided server does not work, because environment variables are never expanded in those entries and such a reference causes the entry to be dropped. The same happens to a definition carrying `command`, `args`, `env`, or `headersHelper`. Both restrictions belong to `managedMcpServers`, the managed setting in Claude Code v2.1.259 and later that gives every user remote MCP servers, and the administrator writes out literal values instead.